Installers at a solar-panel company can connect Claude to the job-scheduling MCP server from the office, yet the login page never loads on a tablet at a customer's house. The server sits behind an MCP tunnel in Claude Enterprise, and the developer had assumed that the tunnel carried the whole OAuth sign-in.

One call never comes from Claude. The authorization endpoint, which is the sign-in URL of the identity provider, is requested by the member's browser. It therefore has to be public, or on a corporate network that the member's device is on. Here the endpoint is on the corporate network, and the tablet isn't.

The company can have installers sign in from a device on that network, or make the authorization endpoint public. Moving it to a tunnel hostname isn't a remedy, since those hostnames accept connections only from Claude.